**Q: My Claude Console organization has promotional credit, but since I linked a third-party app, only my purchased balance drops. Why isn't the promo credit being spent, and what happens when the purchased credit is gone?**

Some promotional credits can't pay for usage under linked billing, the beta feature that bills your organization directly for Claude usage in an app. That's why a purchased balance may go down while a promotional balance stays the same.

If nothing on your account can pay, the app's requests may be refused. Adding funds may not restore them right away, because the purchase can take some time to apply. Anthropic may also change what can pay as its credit programs change.